**Need to turn a Word document into a PowerPoint deck. Which Claude product does that?**

Claude for M365. It lets you use Claude inside Word, Excel, PowerPoint, and Outlook, and its answers are based on your organization's documents. Turning a document into a slide deck is a typical job for it, because Claude for M365 is the product for drafting decks, docs, and email within the Office apps themselves. The same product serves you if the next task is an email in Outlook or a new document in Word. The similarly named Microsoft 365 connector does something else: it brings your Microsoft 365 data into a Claude chat and doesn't work in the Office apps.